An event of type `user.define_outcome` gives a Claude Managed Agents session (beta) its outcome, meaning the end result to produce and the rubric used to measure it. The agent begins working on that goal the moment the session receives the event. A separate user message event is unnecessary, so this Python SDK call is enough for an existing `session` and a markdown string `RUBRIC`:

```python
client.beta.sessions.events.send(
    session_id=session.id,
    events=[
        {
            "type": "user.define_outcome",
            "description": "Build a DCF model for Costco in .xlsx",
            "rubric": {"type": "text", "content": RUBRIC},
        }
    ],
)
```